On paper, the plan for a craft brewery's beer-pairing assistant balanced. The developer would add a speed option that costs money on the Claude API and offset it by having Claude write fewer output tokens. The owner's limit was that cost per task stay at today's level.

Arithmetic doesn't settle it. Under `/claude-api latency-optimize`, pairing a paid latency lever with offsetting savings counts only if two conditions are met. The measured total cost per task must stay within the cost limit, and quality must hold, which the project's eval has to show. If the shorter answers save less than expected, or score lower on the eval, the pairing doesn't qualify.

A lever that fails is still reported. It is described along with its price, so the owner can see what it would cost and decide whether the limit should change.